Five kinds of incoming message are handled by the sample bot in the partner-built Zoom plugin's RTMS (real-time media) overview: `audio`, `transcript`, `chat`, `participant_joined` and `participant_left`. Each message is decoded from JSON and routed by its type:

```javascript
ws.on('message', (data) => {
  const message = JSON.parse(data);
  switch (message.type) {
    case 'audio':
      processAudioChunk(message.data);
      break;
    // transcript, chat, participant_joined, participant_left
  }
});
```

Earlier, when the socket opened, the bot asked for its media by sending `JSON.stringify({ type: 'subscribe', mediaTypes: ['audio', 'transcript', 'chat'] })`.